**A safety ceiling on one response that should rarely fire**

Sometimes an application needs the Claude API itself to end a response that runs far too long. The parameter for that job is `max_tokens`. Lowering it to shave seconds is a misuse, even where general latency advice suggests an output limit. The reason is what gets counted once thinking is enabled: reasoning tokens, tool calls and reply text all draw on the same cap. If the ceiling is small, thinking alone may exhaust it and no answer appears.